A Deno program that needs the Claude API through AWS Bedrock loads Anthropic's TypeScript and JavaScript library by prefixing its package name with `npm:` in the import statement. Deno has to be at v1.28.0 or higher for this to be a supported setup.

```js
import { AnthropicBedrock } from "npm:@anthropic-ai/bedrock-sdk";
```

That line brings in `AnthropicBedrock`, the client class of the Anthropic SDK for AWS Bedrock, whose npm name is `@anthropic-ai/bedrock-sdk`.